International Expansion Planner is an agent in the `employment-legal` plugin of Anthropic's Claude for Legal. It kicks off EOR-vs-entity planning (EOR stands for employer of record) and outside-counsel briefing for a new country. The plugin's Wage & Hour Q&A agent provides jurisdiction-aware employment Q&A for the "quick question" channel. Plans and answers are drafts for attorney review, not legal advice. The commands, in that order:

```
/employment-legal:expansion-kickoff
/employment-legal:wage-hour-qa
```